**Q: Right now I tweak prompts by gut feel and eyeball the results. Does the "Claude on Google Cloud" course offer anything more rigorous than that?**

It does, on both the testing side and the writing side. The Claude Academy course "Claude on Google Cloud" teaches you to design and evaluate prompts with systematic testing workflows and automated grading techniques, which gives you an alternative to judging each output by eye. For writing the prompts themselves, it teaches prompt engineering principles including XML tag structuring, example-based learning and output control. Look for the two sections titled "Prompt evaluation" and "Prompt engineering techniques"; the latter focuses on prompting strategies, evaluation frameworks and systematic testing approaches.